**Q: The `[1m]` label vanished from some model names in Claude Code. I take it the suffix is rejected now and I have to strip it from all my configs?**

You don't have to, because the suffix is still accepted. Claude Code 2.1.311 changed model names and IDs to drop the `[1m]` suffix and its label on models where the suffix has no effect. That condition explains why you see the change on some models: the removal is limited to those for which `[1m]` does nothing. A model name that you wrote with `[1m]` at the end continues to be accepted.